STAR index failure is one of the troubleshooting cases for nf-core/rnaseq in the version 3.22.2 reference of the nextflow-development skill, part of Anthropic's Bio-Research plugin. The reference suggests two alternatives. One is to increase memory:

```bash
--max_memory '64.GB'
```

The other is to provide a pre-built index with `--star_index`, the optional parameter that points to an existing STAR index directory:

```bash
--star_index /path/to/star/
```